**Contracts and code repos: can the claude-for-legal IP plugin review both?**

Yes, through two different skills. In the `ip-legal` plugin of Anthropic's claude-for-legal repository, ip-clause-review looks at the IP clauses in MSAs, SOWs, licenses and contractor agreements. For code, oss-review checks the open source licenses found in a repository against your practice's open source software (OSS) policy. The commands are:

```
/ip-legal:ip-clause-review [file]
/ip-legal:oss-review [repo / file list]
```

The oss-review skill flags license obligations and incompatibilities but does not approve a commercial-use decision, which engineering and legal make together.